A yoga instructor has built a class-schedule app, but students find the screens confusing. She asks fellow builders in the platform's chat community which AI to use for fixing the layout.

On Base44, which lets users choose the model that generates their app, this kind of exchange is common. The Base44 team said that users in its Discord constantly share tips and that one pattern emerged immediately: "people kept recommending Claude, especially for UX improvements and getting apps started." UX means user experience, how an app feels to use. One user put it this way: "If I want a UX change, I use Claude."

According to Anthropic's case study, such feedback informed Base44's architecture, which routes design and UX tasks to Claude automatically. The instructor's layout request is the type of task that gets sent to Claude without her choosing it.